**`POST https://auth.claude.com/v1/oauth/revoke`**

The revoke endpoint unlinks a Linked billing customer from your back end in Claude Platform OAuth (beta). It takes a JSON body that names the connection and carries your app's client authentication: `client_id`, `client_assertion_type` and `client_assertion`. The client assertion is a JWT for your app's **Expected audience**. This Python example uses `httpx2`, which comes with the Anthropic SDK, and reads the assertion from the file named by `CLIENT_ASSERTION_FILE`.

```python
import os
from pathlib import Path

import httpx2

assertion_file = Path(os.environ["CLIENT_ASSERTION_FILE"])

response = httpx2.post(
    "https://auth.claude.com/v1/oauth/revoke",
    json={
        "connection_id": "ocon_01HV9Z",
        "client_id": "clid_01ABcDeFgHiJkLmNoPqRsTuV",
        "client_assertion_type": "urn:ietf:params:oauth:client-assertion-type:jwt-bearer",
        "client_assertion": assertion_file.read_text().strip(),
    },
    timeout=10,
)
```